`anthropic.Stream` and `anthropic.AsyncStream` no longer match objects from `client.messages.stream()` in `isinstance` checks under the `anthropic` Python SDK 1.x. The result is `False`, since the compatibility shim and its `DeprecationWarning` were removed. Test against `MessageStream` or `AsyncMessageStream` from `anthropic.lib.streaming` for those objects. `Stream` remains correct only for a raw stream from `create(stream=True)`.

```python
# 0.x check meant for messages.stream() objects
isinstance(x, anthropic.Stream)

# 1.x
isinstance(x, anthropic.lib.streaming.MessageStream)
```